Memory, routines, and the `Configure` page are the parts of Claude Tag that a person uses from within a Slack channel, without being an Owner, a Claude Tag admin, or a channel manager. A routine might post a report on Monday morning before anyone opens Slack. In Claude Tag's list of who can do what, this is the channel member's level. Editing on `Configure` depends on the `Channel member edits` setting, since `Block` on a parent scope removes it.